A developer at a scheduling service for dental clinics keeps each customer as one flat record: name, country, signup date, account state and an internal number. She wants to register these customers with Anthropic and has to map the columns onto a request body.

Create User Profile on the Claude API (`POST /v1/user_profiles`) uses two levels. `name` and `metadata` sit at the top. `account_status`, `country`, `entity_type`, `onboarded_at` and the platform's own `reference_id` go inside `external_user_details`, the object that holds details as the platform states them:

```json
{
  "external_user_details": {
    "account_status": "active",
    "country": "US",
    "entity_type": "business",
    "onboarded_at": "2024-11-02T08:15:00Z",
    "reference_id": "user_12345"
  },
  "metadata": {},
  "name": "Example User"
}
```

Every nested field is optional. The legacy beta headers `user-profiles-2026-03-24` and `user-profiles-2026-08-18` do not accept `external_user_details`. They take a top-level `external_id` instead, and `user-profiles-2026-08-18` also takes `external_user_onboarded_at`.